**Why Anthropic calls the DOCX skill strong**

The DOCX skill, an example in Anthropic's November 19, 2025 article "How to create Skills," is credited there with three strengths. It provides a clear decision tree that routes Claude to the right workflow based on task type. It uses progressive disclosure, keeping the main file lean and referencing detailed implementation files only when needed. It also includes concrete good/bad examples that show exactly how to implement complex patterns such as tracked changes.